Tire sizes broke the service-note summarizer at a car repair shop. The Bash script sends a mechanic's notes to the Claude API with cURL and cuts the reply out with `sed`, stopping at the next double quote. When Claude wrote about 17" wheels, the saved summary ended at the number.

The fix is `jq`, a command-line tool that parses JSON and extracts fields from it. For Claude API responses in a shell script, use `jq` and leave `grep` and `sed` out. A JSON string can contain any character, so regex parsing breaks on quotes, escapes and multi-line content. Patching the pattern for inch marks would still leave the other cases broken.

With the cURL output stored in `response`, this line prints the summary:

```bash
echo "$response" | jq -r 'first(.content[] | select(.type == "text")).text'
```